**Q: I'm new to Linux limits. Someone told me to just use `ulimit -u` for our Claude Code self-hosted runner. Where does it go, and does it limit only the runner?**

Set `ulimit -u` in the shell or service that launches the runner. It reaches further than the runner, though: the limit is shared by everything on the host that runs under the runner's user ID, so other programs using that account consume the same allowance. Threads are included in the count, not only processes. One exception matters a lot: the limit isn't enforced for root, so a runner started as root gets no protection from it. A runner is the process that executes Claude Code cloud sessions in a self-hosted environment, which is in public beta on Team and Enterprise plans.